An account executive has a call this afternoon with a customer he barely knows, a quarterly review to assemble, and deal records a week out of date. He wants help, but he wants to check any record changes himself.

The sales sample tasks on Anthropic's Claude product overview page, shown on "Opus High," match all three. For a pre-call brief, Claude pulls account history and open deals from Salesforce, reads the deal thread in Slack and writes the brief in Word. For a QBR, it pulls Salesforce seat and usage exports and builds five PowerPoint slides.

For the records, Claude reads call transcripts and notes in Gong and drafts 11 field updates to Salesforce opportunities, covering next steps, notes, methodology and competition. Nothing is saved, because the user's request ended with "Show me the changes before saving."